**How to initialize and join with Zoom Meeting SDK Web Component View**

Component View embeds a Zoom meeting in a container element of a web page. These steps follow the zoom-meeting-sdk-web skill of the partner-built Zoom plugin in Anthropic's knowledge-work-plugins repository.

**Step 1: create and initialize the client.** Only `zoomAppRoot`, the container HTMLElement, is required. The example turns on `patchJsMedia`, which applies media fixes automatically, and `leaveOnPageUnload`, which cleans up on page unload. Both default to false, as does `debug`. Setting `enableHD` enables 720p, and `enableFullHD` enables 1080p.

```javascript
const client = ZoomMtgEmbedded.createClient();

await client.init({
  zoomAppRoot: document.getElementById('meetingSDKElement'),
  language: 'en-US',
  patchJsMedia: true,
  leaveOnPageUnload: true,
  customize: {
    video: { isResizable: true },
    meetingInfo: ['topic', 'host', 'mn'],
    toolbar: {
      buttons: [
        {
          text: 'Custom Button',
          className: 'custom-btn',
          onClick: () => {
            console.log('Custom button clicked');
          }
        }
      ]
    }
  }
});
```

**Step 2: adjust `customize`.** Besides `isResizable`, the `video` key accepts `viewSizes: { default: { width, height } }`. The `meetingInfo` array takes the values 'topic', 'host', 'mn', 'pwd', 'telPwd', 'invite', 'participant', 'dc' and 'enctype'. Every entry in `toolbar.buttons` is described by `text`, `className` and `onClick`.

**Step 3: join.** The signature comes from the app's backend.

```javascript
await client.join({ signature, sdkKey, meetingNumber, userName, password });
```

The first four fields are mandatory, and `meetingNumber` may be a string or a number. Write `password` in lowercase here, because the capital-W `passWord` belongs to Client View, the full-page option. Add `zak` to supply the host's ZAK token, `tk` to supply a registration token, or `userEmail`, which is optional.